A design for a Claude Enterprise MCP tunnel might state that the deployment never holds the key of the certificate authority (CA). That statement eliminates two of the three certificate options. A setup token leaves the key in the deployment, and so does "your own CA". The remaining choice is "your own server certificate", under which the key lives in your own certificate system. It comes with extra work, because you then issue, check and renew the server certificate for the tunnel stack's proxy.